**Q: We've only thought of Claude Tag as an on-call tool. Could I hand it an ordinary ticket too? And what happens if the ticket turns out to be big?**

You can. Claude Tag, in public beta and currently available in Slack, picks up work beyond incidents. Tag Claude on a ticket over MCP, or ask it in the channel, and it triages the request.

What comes back depends on size. A small, well-bounded fix arrives as a PR that goes through the review gate. Anything larger is written up as `intent.md`, the planning document for Stage 1 (Plan) of the AI-native SDLC playbook, and moves through the later stages from there. Once tickets and channel requests produce `intent.md` files this way, the loop starts feeding itself.